**IP allowlist and Claude Managed Agents**

A Claude Platform organization's IP allowlist, a beta list of trusted IP ranges, applies to five Claude Managed Agents endpoints: Agents, Sessions, Environments, Vaults, and Memory stores. Requests made with an API key and requests made with a Workload Identity Federation token are both covered. The coverage stops at those requests. The agents themselves are outside it, and so is any networking in the Claude Managed Agents runtime.